Dmitri, a front-end developer, has a prototype that slices microphone audio into pieces and uploads each one for transcription. He is stuck on two numbers: how long each piece should be, and how many should be under way at once.

The Scribe skill in the partner-built Zoom plugin gives recommended starting values for this browser microphone pseudo-streaming with Zoom Scribe, where repeated short file uploads stand in for a live stream. The chunk size to start with is 5 seconds, and the acceptable range is 5-10 seconds. For concurrency, the skill suggests 2-3 in-flight chunks.

Dmitri begins with 5-second chunks and lets two or three be in flight together. The skill limits this approach to a lightweight browser demo or a rough incremental transcript.